Model choice for Claude support ticket routing comes down to three trade-offs: cost, accuracy, and response time. Ticket routing means having Claude read a support ticket and assign it a category that decides where it goes. A developer weighs how much each classification costs, how often the label is right, and how quickly the answer arrives, then selects the Claude model whose balance fits the workload.